While testing a PHP collaborative-fiction site, a developer sees a long horror story return a turn with no summary text and an unexpected stop reason. The site uses threshold compaction, the Claude Messages API beta (header `compact-2026-01-12`) that summarizes older context, with `pause_after_compaction` turned on in the `compact_20260112` edit.

A stop reason of `refusal` on such a turn means safeguards blocked the summary. The API pauses anyway and returns a `compaction` block with no summary in it, so the site has to keep the original messages when it continues.

To learn why, read `stop_details`, which gives the policy category if there is one; the code should allow for its absence. The name varies by SDK: PHP and Java use `stopDetails`, while C# and Go use `StopDetails`. Detecting the pause by the presence of the `compaction` block covers this case as well as an ordinary pause.